Next week's lunchtime study group needs a talk to watch, and the platform engineer who organizes it has been collecting requests. One colleague wants to know how to coordinate several AI agents. Another asks how to design an agent that works on its own. A third wants to hear what real teams had to weigh when they made their choices.

The Code with Claude session in which Cognition, Gamma and Harvey talked about building AI-native products matches those requests. The conversation covered four subjects: multi-agent orchestration (coordinating several agents), MCP in production, autonomous agent design, and the tradeoffs each team had worked through along the way.

The organizer can find the San Francisco session on claude.com under the title "Building AI-native: Inside the stacks powering Cognition, Gamma, and Harvey," and play it for the group from the "Watch recording" link.